A birdwatching app has a lead agent that asks three helpers to gather migration sightings by region. Its developer expects each request to block like a function call, so the progress screen assumes that findings appear in the same turn that starts the helper. The screen shows nothing.

Claude Managed Agents multiagent sessions (beta) work differently. When the coordinator spawns a subagent, the spawn returns immediately. The subagent works in its own thread, a separate conversation in the shared container, and its report reaches the coordinator in a later turn. Threads run in parallel, so all three regional searches can be under way together.

The client still creates one session and reads one stream, and it should keep reading past the turn that delegated. In the coordinator's `system` prompt, a line such as "Write the summary only after all three regional reports have arrived" matches this timing.